A legal-drafting startup calls the Claude API directly and plans a model picker. Some features are single requests and others are long-running agents, and the team wants Claude to reason only when a request is hard, whichever model is chosen.

Adaptive thinking does that: Claude decides per request whether to think and for how long. On the Claude API it is available in both the Messages API and Managed Agents, with the same models for each:

* Claude Fable 5.2, Fable 5.1 and Fable 5
* Claude Mythos 5.2, Mythos 5.1, Mythos 5 and Mythos Preview
* Claude Opus 5.6, Opus 5.5, Opus 5, Opus 4.8, Opus 4.7 and Opus 4.6
* Claude Sonnet 5.6, Sonnet 5.5, Sonnet 5 and Sonnet 4.6
* Claude Haiku 5.5

Messages API requests can set `thinking` to `{"type": "adaptive"}`. In Managed Agents, it is always on.